On the admin machine of a solar-panel quoting tool, a shell profile has exported a Claude key for months. The developer has now added an admin token for a staff-change script and assumes that the newer variable wins.

It doesn't. If `ANTHROPIC_API_KEY` and `ANTHROPIC_AUTH_TOKEN` are both set, the Claude SDK and the `ant` CLI send the API key. In a Claude Console organization, Admin API calls that invite people or add, change or remove members are sent with an access token, so the key variable has to go:

```bash
unset ANTHROPIC_API_KEY
ant auth login --profile admin --admin
export ANTHROPIC_AUTH_TOKEN=$(ant auth print-credentials \
  --profile admin --access-token)
```

The `--admin` flag adds the `org:admin` scope, which takes the admin role to obtain. This sign-in also makes `admin` the CLI's active profile, so he switches back afterward. Claude Enterprise organizations use the User management samples in place of these Admin API examples.